**So my teammate handed me a Claude workspace key ages ago, and I've been using it for prototyping on my desktop ever since. Now I hear those are legacy. Should I just generate myself a personal key and paste that in?**

For code that you run on your own computer, replace the legacy workspace key with CLI sign-in. Claude Platform matches the replacement to where the code runs, and your desktop prototypes are the case that CLI sign-in covers.

Personal and service account keys are the replacement for other code, meaning code that neither runs on your own computer nor has an identity provider. A personal key still has a place on your machine: if a tool that only you run asks for a key, give it one. It acts as you, with your roles.